**Q: I want Claude's posts in our incident channel to use a different format and a stricter cutoff. In the oncall-kit I just edit the routine text for that, right?**

No. In Anthropic's oncall-kit, routines (the standing prompts pasted into the channel) are thin on purpose. They decide when and where work runs. How the work is done is decided by `ONCALL.md` and the skills, which are markdown instruction files that each tell Claude how to do one job, such as triaging an alert or writing a handoff.

A threshold or a format counts as policy. The `templates/routines.md` file puts it this way: "If you're tempted to put a threshold or a format into a routine, stop — that's policy, PR it into the repo instead." Edit the routine when you want another schedule or channel, and open a pull request for the format and the cutoff.